spArxx.io, a timestamping connector in the Claude marketplace, anchors every timestamp it issues to the Polygon blockchain. The company says each one is "independently verifiable forever after." It also states that checking a timestamp requires no trust in spArxx.io beyond the public chain itself, which in this case is Polygon.